Wen is a backend developer building a booking service in Claude Code. Halfway through, she wants to see what the admin screen might look like before writing any front-end code. Her usual workaround is a pencil sketch photographed and sent to a teammate.

She can start the mockup from Claude Code itself. Claude Design, which creates designs and interactive prototypes by chatting with Claude, works from Claude Code on desktop or in the terminal. The command that creates a new design is:

```
/design
```

The command is optional. Wen can also ask Claude in plain words to turn her idea into a design, describing an admin screen that lists upcoming bookings. A similarly named command, `/design-sync`, has a different job: it pulls in a design system.